**How to hand an ongoing job to Claude Tag**

An ongoing job is a responsibility that Claude keeps running in a channel over time, rather than a single request. Setting one up in Claude Tag takes four steps.

**1. Give the work a channel.** Create a channel or pick an existing one where the work will live. You and Claude both post there.

**2. Connect what Claude needs to read.** That means the tracker, the channels where the work happens, and the docs where decisions land. Confirm the access by asking in the channel:

```
what can you access from here?
```

**3. State the goal, what Claude owns, and which decisions to check with you on.** The goal is the channel's north star, which is one measurable outcome set by a person. Once Claude has a goal to work toward, it can propose work instead of only responding when something is stuck. For a launch, include something like this in your message:

> "The goal: we launch on October 14 with no open blockers. You own keeping us unblocked until then. Read the tracker and these channels. When something is stuck, find out whether we need information or a decision. Get the information yourself. Bring me anything about scope, timeline, or a real trade-off, grouped twice a week."

**4. Correct Claude as it goes.** Feedback runs in both directions. When Claude surfaces something useful, say so in the thread, and do the same when it misses something. In either case, save the pattern.